"Claude Code 101" and "Claude Code in action" are the two Claude Academy courses with Claude Code in their titles, and they sit in different groups of the catalog. "Claude Code 101" is under "Start your journey", with 12 lessons taking 1.5 hr. "Claude Code in action" is under "Learn the products", with 9 lessons taking 1 hr. Each has 1 quiz and a completion badge.